# The `@` character in `ant` request bodies

`ant`, the command-line tool for the Claude API, accepts request data by three routes. Flags carry scalar fields and short structured values. A JSON or YAML document on standard input carries nested or multiline bodies. The third route, the `@file` reference, fills a string or binary field with the contents of a file, and it is used inside a stdin document or a structured flag value.

A scanned PDF shows why the third route exists. The Messages API request below has a `document` block with a base64 `source`, and the reference stands in for the `data` value:

```bash
ant messages create \
  --model claude-opus-5-6 \
  --max-tokens 1024 \
  --message '{role: user, content: [
    {type: document, source: {type: base64, media_type: application/pdf, data: "@./scan.pdf"}},
    {type: text, text: "Extract the text from this scanned document."}
  ]}'
```

No separate encoding step is needed. The CLI identifies the type of the file and converts binary files to base64 automatically. When you want to fix the encoding yourself, begin the reference with `@file://` for plain text or with `@data://` for base64.

Because a leading `@` has this meaning, text that really starts with the character, such as a user handle, has to be escaped in a stdin document or in a structured value like that of `--message`. The right escape follows the quotes in the YAML or JSON, and the shell's quotes play no part in the choice:

| How the value is quoted | Write |
| --- | --- |
| Double quotes (YAML or JSON) | `"\\@username"` |
| Single quotes or none (YAML) | `\@username` |